**Are Claude's code execution tool and bash tool just two doors into the same machine? I'm planning to turn on both.**

They lead to different machines. A Claude API request that includes both tools gives Claude two separate execution environments. The bash tool is tied to your local bash session, which your application owns and runs. The code execution tool is tied to Anthropic's sandboxed container.

State isn't shared between the two. An environment variable exported in your bash session doesn't exist in the container, and a file created in the container isn't in your session's working directory. When you enable both, prompt Claude to distinguish the environments so that it's clear which one holds what.